**Who verifies "Customer use" on our Microsoft Foundry organization?**

*It's linked to our Claude API org in the Verification Portal. Terms acceptance is coming up.*

Your Anthropic account team. When a linked organization is on a cloud platform, ask them to check its **Customer use** setting. The setting decides coverage: you accept the Platform Zero Data Retention terms once, in a linked organization on the Claude API, and that covers only the linked organizations that are set to **Customer use** and aren't HIPAA-ready. Being linked doesn't bring your Foundry organization under the terms if the setting is something else, so send the account team the question for that organization and for any other linked one on a cloud platform.